News breaks overnight of a newly disclosed flaw, and an on-call incident responder spends the next several days chasing colleagues and spreadsheets to learn whether her company is exposed. Afterward she asks how much faster an automated approach could be.

The Cogent case study on claude.com gives two figures for Cogent, a cybersecurity startup whose platform uses Claude. Response time to zero-day vulnerabilities fell to 30 minutes, where it had previously taken days of manual investigation and coordination. Average investigation time also dropped, from days to minutes. In Cogent's platform, an investigative agent works autonomously on context gathered continuously from scanners, logs, asset inventories and threat feeds, tracing asset ownership and building a risk score. Both numbers are results that the case study reports for Cogent.